After 28 days of age, an object of Sealed Safety Data is deleted from a Google Cloud Storage bucket that serves as customer-owned storage for Enterprise Frontier Safeguards (EFS), which is in beta. The age applies object by object. The deletion comes from settings that you have to leave unchanged, namely the bucket's own lifecycle rules.